Printing Claude's text while it streams in PHP means picking out the events that hold a text fragment. The Claude PHP SDK supports this with two `instanceof` checks: the event must be an `Anthropic\Messages\RawContentBlockDeltaEvent`, and its `delta` must be an `Anthropic\Messages\TextDelta`. The named-parameter call below requires SDK v0.5.0+.

```php
use Anthropic\Messages\RawContentBlockDeltaEvent;
use Anthropic\Messages\TextDelta;

$stream = $client->messages->createStream(
    model: 'claude-opus-5-6',
    maxTokens: 64000,
    messages: [['role' => 'user', 'content' => 'Write a haiku']],
);

foreach ($stream as $event) {
    if ($event instanceof RawContentBlockDeltaEvent && $event->delta instanceof TextDelta) {
        echo $event->delta->text;
    }
}
```